A recipe planning app has a moderation screen that should show which user profiles Anthropic has restricted or banned. The profiles it fetches from the Claude API have no such information, and filtering the list by status returns a `400`.

Check the request's `anthropic-beta` header. When it has `user-profiles-2026-09-04` or an earlier user profiles beta, two things happen:

- Responses leave out `enforcement_status`, the summary of a profile's standing, and `enforcement_actions`, its list of open actions.
- The `enforcement_status[]` list filter returns a `400`.

The app's shared HTTP client adds this header to every call:

```
anthropic-beta: user-profiles-2026-09-04
```

Removing that beta from the requests brings the fields back. The same fix matters for any handler built for organization webhooks (beta), since such a handler retrieves the profile to read these fields.